`mcp_toolset` in Claude Managed Agents defaults to the `always_ask` permission policy, and the recommendation is to leave that default alone. `always_ask` is the policy for any tool whose calls a person must review before they run. It is not limited to MCP: a developer who sets the prebuilt toolset's `default_config` to `permission_policy: {type: auto}` can still put `always_ask` on an individual tool that needs a human check.